The `version` value on a Claude Managed Agents agent is the integer a session uses to pin itself to one immutable configuration. It comes back in the response of both `agents.create()` and `agents.update()`, and it should be stored alongside the `agent_id`. For an existing agent, `GET /v1/agents/{id}` reports the current latest number in `.version`. In Python, with `agent` holding such a response:

```python
session = client.beta.sessions.create(
    agent={"type": "agent", "id": agent.id, "version": agent.version},
    environment_id=environment_id,
)
```